**Searched the Terraform Registry pages for a session resource under `anthropics/anthropic`. Nothing. Am I on an old release?**

Upgrading won't surface one, because Managed Agents sessions aren't resources in the Anthropic Terraform provider. Terraform's job here is to hand over the values that a session needs.

You have two routes, depending on how the session should start:

* **On demand:** output the required values from your Terraform configuration (at minimum the agent's `id` and the `environment_id`), and pass them to the SDK's method for creating a session.
* **On a schedule:** use a scheduled deployment instead of starting the sessions yourself.